A Claude-made home screen widget in Claude for Android keeps your counts, lists, and other entries on the device, and two changes to its setup erase them. The first is disconnecting or turning off an app that the widget uses. The second is asking Claude to change which services or actions the widget uses. Since entries aren't synced or backed up, no other device holds a copy. These widgets are in beta on the Pro, Max, and Ultra plans.